The weekly release notes for a game studio come from a Claude Managed Agents deployment, and they read too formally. A developer wants to rewrite the agent's system prompt and wonders whether she must also update the deployment by hand.

Since both resources are files managed by `ant apply` (Anthropic CLI, `ant` 2.18.0 or later), the change is one edit and one command. In an agent's Markdown file the body is the system prompt, so she edits the body of `agents/release-notes.md` and runs:

```sh
ant apply
```

With no arguments, the command reconciles every file that `claude-lock.json` already tracks, prints the plan and asks for confirmation in the terminal. The agent gets a new version. Whatever references it, such as a deployment containing `agent: ../agents/release-notes.md`, is updated in the same run. Other managed resources are changed the same way, by editing their file and applying again.